**Q: Checking my understanding before I build a monitor: editing a Claude API telemetry destination doesn't wipe its recorded delivery results, and new delivery results don't bump `updated_at`. True on both counts?**

Both are true. In the Claude API's beta Telemetry Destinations endpoints, the delivery health fields hold the most recent delivery results that the API records for a registered OpenTelemetry destination. Changing the destination's configuration or its state, for example by enabling it again, doesn't reset those fields. In the other direction, a change to the delivery health fields leaves the destination's `updated_at` untouched.

The same rules apply to `BetaTelemetryDestinationDeliveryHealth` and to the per-signal `BetaTelemetryDestinationSignalDeliveryHealth`. Your monitor can't use `updated_at` to detect new delivery results.